Claude in Microsoft Foundry treats fast mode for Claude Fable 5.2 as a model with an ID of its own:

```
claude-fable-5-2-fast
```

This differs from `claude-fable-5-2`, the model's Claude API ID. Fast mode on Foundry applies to Messages API requests, and it is available for deployments that are hosted on Anthropic.